OpenTelemetry support in the Anthropic Python SDK is activated from the application side. Your code registers an OpenTelemetry tracer provider, and from then on the SDK emits a span, a trace record of one operation, for each request that it sends to the Claude API. Those spans can be sent on to an observability platform.